Priya maintains a weather-data library whose contributor notes for coding agents live in a file called `AGENTS.md`. She has started using Claude Code and wonders whether she must copy those notes into a `CLAUDE.md` before they count as project instructions.

Claude Code already handles this through agents-md, one of its mods. A mod is a plugin whose behaviour lives in a hooks module, and this one ships inside Claude Code. It reads `AGENTS.md` as project instructions the way Claude Code reads `CLAUDE.md`.

One option, `instructionFiles`, controls it, and it takes four values:

- `claude-md`
- `claude-md-or-agents-md` (the default)
- `claude-md-and-agents-md`
- `managed-only`

Because the default gives a project with no instruction files of its own its `AGENTS.md` files instead, Priya's library needs no copy as long as it has no `CLAUDE.md`, `.claude/CLAUDE.md` or `CLAUDE.local.md`.